Tomás has taken over his family's bike shop and buys from three suppliers. He wants to know what a proper order document should contain and how many he needs.

The inventory-planner skill in Anthropic's Small Business plugin has Claude draft one purchase order (PO) per vendor, so approved orders from three suppliers mean three POs. The standard contents are:

- the PO number
- the date, and a requested delivery date based on lead time
- ship-to and bill-to
- line items, each with SKU, description, quantity, pack or unit of measure, unit price and extended price
- subtotal, expected freight and total
- the owner's terms, payment method and contact

A line from the skill's worked example shows quantity, description, unit price and extended price together: 24 ea, 45/5 capacitor, USD 11.40 ea, USD 273.60. Drafting needs the owner's explicit yes.